**Dependency audit ticket: why is OkHttp in our build? (Anthropic Java SDK)**

**Finding.** The dependency report for our Claude API integration lists OkHttp, although our Gradle file declares only this line:

```kotlin
implementation("com.anthropic:anthropic-java:3.27.0")
```

**Explanation.** `anthropic-java` is an umbrella artifact without logic of its own. It pulls in two others and exposes their APIs:

| Artifact | Depends on OkHttp | Provides |
|---|---|---|
| `anthropic-java-core` | No | Core SDK logic, `AnthropicClient`, `AnthropicClientAsync` and their implementation classes |
| `anthropic-java-client-okhttp` | Yes | `AnthropicOkHttpClient` and `AnthropicOkHttpClientAsync` |

OkHttp therefore arrives through the second artifact.

**Are we locked in?** We are not. The client types in `anthropic-java-core` can all operate on any HTTP client. The three-artifact layout means that a project replacing the default HTTP client avoids unnecessary dependencies.

**Related request.** A teammate asked whether we could stay on OkHttp and change how the SDK uses it. The Java SDK supports a customized `OkHttpClient`. We would replace `anthropic-java` with `anthropic-java-core` in the build. Next we would take the `OkHttpClient` class that belongs to `anthropic-java-client-okhttp`, copy it into our repository and customize the copy. Finally we would construct `AnthropicClientImpl` or `AnthropicClientAsyncImpl` using that customized client.

**Resolution.** The build stays as it is for now. The SDK's available network options should be tried before the default client is replaced, and the teammate has not yet tested them. The ticket reopens if those options turn out not to meet the need.